**`read -rs TOKEN` subshell for writing `data/connect-token`**

This subshell prompts for the connect token of a Claude Enterprise MCP tunnel and writes it to `data/connect-token` on a Docker Compose host, with mode `0400` and owner and group `65532`. Run it from the deployment directory. The listing at the end should show the current time and a size above zero.

```bash
(
  sudo -v && printf 'Connect token: ' && read -rs TOKEN; echo
  [ -n "$TOKEN" ] && printf %s "$TOKEN" |
    sudo install -m 0400 -o 65532 -g 65532 /dev/stdin data/connect-token &&
    sudo ls -l data/connect-token
)
```